When a new feature depends on something an AI coding tool built a few steps ago, the prompt should point to that earlier piece by name. A developer adding access control, for instance, would write "Using the authentication middleware from earlier, now add role-based permissions." Making such references explicit is advice from Anthropic, given in its article on organization-wide adoption of tools like Claude Code, "How to scale agentic coding across your engineering organization."